# Skills in self-hosted Claude Managed Agents 0.20.0: naming, origin, and storage

Three items in the upgrade from 0.18.0 or earlier to 0.20.0 concern skills. They cover what skills are called, where they come from, and where they're kept.

## Naming

Skill names have to be unique across an agent and its subagents. The rule concerns two *different* skills that carry the same `name`. When that collision exists, you can't create a session, although the same request worked in 0.18.0. The remedy is to remove one skill or give it another name.

## Origin

A session that uses a Git repository gained another supply of skills. Release 0.20.0 began telling agents to follow whatever skills are in this directory of the repository:

```
.claude/skills
```

Commit rights to the repository thus became a way to direct the agent. Check who holds them for each repository that your sessions use.

## Storage

The `skills.store` server setting keeps skills in a bucket. Like other server settings, it goes under `server.config` in the server values file on Kubernetes, or in `compose.config.yaml` on Docker Compose. Its timing matters more than its placement. Once servers have run with `skills.store`, releases 0.18.0 and earlier don't start on your database. Postpone it until you're certain that you'll keep 0.20.0.

Of the three, the naming fix and the commit review belong before the maintenance window, and the storage move waits until the rollback question is settled.